**OG Ads Manager: Scope and Confirmation Rule**

OG Ads Manager is a plugin listed in the Claude marketplace. It lets a user report on and manage advertising accounts from Claude, and its listing names nine ad platforms: Google Ads, Meta Ads, Microsoft Advertising, TikTok Ads, LinkedIn Ads, Apple Ads, Snapchat Ads, Reddit Ads and ChatGPT Ads.

The plugin's reach extends past the ad platforms. Four further services are named for the same reporting and management: GA4 (Google Analytics 4), Search Console, Tag Manager and Merchant Center.

Because the plugin manages these services as well as reporting on them, its listing states when an action waits for the user. Every change to an ad account, a website or public content returns a preview first, and the change applies only after the user confirms it. Three kinds of action run without a preview: connection links, support reports and data reads.

The listing shows six components under "What's included": `ai-server`, `analytics-search`, `apple-ads`, `business-profile`, `chatgpt-ads` and `client-reporting`. Each works with Opus Growth, a name that appears in all six descriptions. Five of the components are described as working "with Opus Growth", while `ai-server` is described as covering websites hosted on Opus Growth AI Server.